**Personal connectors serve only their owner**

Personal connectors in Claude Tag, meaning the tools a user adds to their own claude.ai account, are used only while Claude works on a request that same user made. A request from anyone else neither controls nor uses them, and sharing a Slack channel doesn't change that. When a teammate posts an identical request, Claude can offer to use the connector on the teammate's own claude.ai account instead.